Server tools are tools that the Claude API runs for you, and both the web fetch tool and the web search tool belong to that group. Neither needs a browser on your end. That makes them lighter than the browser use tool, which requires your application to operate a browser. They suit reading pages that you can point Claude to and finding sources on the web.